**`parse()`, `json()`, `text()` and `read()` with the async client**

`parse()`, `json()`, `text()` and `read()` are the four methods of a `.with_raw_response` result that must be awaited when the async client of the `anthropic` Python SDK 1.x is used. This is a breaking change from 0.x, so each async Claude API call site that uses one of them gains an `await` during the upgrade.

```python
parsed = await response.parse()
data = await response.json()
text = await response.text()
body = await response.read()
```